**Q: Fallback values for Claude Code slash-command arguments the user leaves out?**

The advanced-workflows reference in the command-development skill of Anthropic's plugin-dev plugin handles optional arguments with shell-style default syntax. Its example is a deploy command that takes two positional arguments, an environment and a version, both named in `argument-hint`:

```markdown
---
description: Deploy with optional version
argument-hint: [environment] [version]
---

Environment: ${1:-staging}
Version: ${2:-latest}

Deploying ${2:-latest} to ${1:-staging}...
```

Here `${1:-staging}` makes the environment staging when the first argument is missing, and `${2:-latest}` makes the version latest when the second is missing. The template ends with a note telling the user which defaults apply to missing arguments.